An engineer who asks Claude to fix, apply or remediate one or more recommendation keys is making the request that one skill in the Griffin31 plugin is meant for. The changes that carry out those Griffin31 recommendations happen in the customer's Microsoft admin portals. Each change is an approved one, and they are made one at a time. The skill responsible is called remediate.